Trouble with an agent can take many forms. A turn ends with work unfinished, approval requests multiply, caution accumulates, nobody seems to own the code, progress goes unreported, or too many subagents start. A final report may be hard to follow, a request may be refused, the effort level (how much the model thinks) may be a poor fit, or the prompt and harness may date from an earlier model. Each of these topics is covered by Anthropic's model-specific prompting patterns for Claude Fable 5.2 and Claude Mythos 5.2.